`cc-plugin-telemetry` is a built-in Claude Code mod that sends the analytics records logged by some mods, such as built-in ones. A mod is a plugin of event handlers that runs inside Claude Code. This one is on wherever Claude Code's own analytics are on. Disabling it in `/plugin` leaves Claude Code's own analytics running; to stop both the mod and those analytics, set `DISABLE_TELEMETRY`.